**Save everything, share selectively**

Two requirements meet when hill-climbing a Claude-powered app on a fixed eval. The report and its before/after pairs depend on having transcripts for held-out test cases, yet proposals for the next change must not draw on those cases. Withholding test transcripts from disk would break the first requirement, so every run stores them. The second is met by controlling what gets handed over: the Analyze step passes on train files only. That hand-off is what enforces the train/test wall.